**Q: What's the shortest official route to a first Claude Managed Agents launch, and is there help for it inside Claude Code?**

The examples bank of Anthropic's launch-your-agent skill describes the Claude Managed Agents Quickstart as "the minimal four-call launch." According to that file, the Quickstart also points at a command to use inside Claude Code:

```
/claude-api managed-agents-onboard
```

The same file notes that the Quickstart's default agent is a coding assistant that writes code, runs it and verifies the output file. The bank was collected on 2026-06-14 and says that live sources win over it, so the current Quickstart page takes precedence if the two differ.